Prompt caching, the Claude API feature that lowers latency and cost, depends on an exact match. The beginning of your prompt must be byte-for-byte identical to that of a recent request, or the savings do not apply. Small changes break the match silently. Examples include putting tools in a different order, interpolating a timestamp into the system prompt, and editing a message earlier in the conversation.